**For a prototype, can the browser that Claude drives run directly on my dev laptop, which is on the VPN and serves things on localhost?**

Move it off the laptop. With Claude's browser use tool, the browser and the executor (your code that carries out each call) belong in a dedicated container or virtual machine with minimal privileges and no access to sensitive filesystems or internal networks. A VPN-connected laptop full of your files fails both conditions.

Block loopback, link-local, and private address ranges as well, unless the task needs them. Any other tool you run alongside the browser should get the same isolation.